**Opening with an action verb instead of a question**

A prompt that begins with "Write," "Create," or "Generate" gives Claude an instruction, whereas a prompt ending in a question mark only asks something. Choosing instructions over questions and putting an action verb first are both decisions about the structure of the request. Claude Academy's "Claude with Amazon Bedrock" course calls this being "direct" and recommends it for the first line of a prompt.